Seeing this text in a failed Messages API response means the request asked Claude Sonnet 5.6 to run without thinking:

```text
"thinking.type.between_tools" is not supported for this model. Use "thinking.type.adaptive" and to minimize thinking, set "output_config.effort" to "low".
```

The type named here, `between_tools`, is how Claude Sonnet 5.5 turns thinking off. Code from Claude Sonnet 5, 4.6, 4.5, 4, Claude Haiku 5.5 or Claude Haiku 4.5 that sends `thinking={"type": "disabled"}` gets the same advice with `disabled` in the message. Both cases are a 400 `invalid_request_error`.